**Learning why Anthropic disabled an organization webhook**

Anthropic can disable an organization's webhook endpoint automatically, and Terraform can show the cause. The explanation covers automatic disabling only, so an endpoint that is enabled, or one that its user disabled, shows an empty string in its place. In the public beta Anthropic Terraform provider, the explanation is held in `disabled_reason`, a read-only String attribute of the `anthropic_beta_organization_webhook` data source.